The Usage and Cost Analytics API is the preferred way to profile Claude API spend. Its requests read reports and call no model, so they consume no tokens, and they return real numbers in place of estimates. Access needs a credential, and which credential depends on the organization type and the platform. Individual accounts have none. Where no credential exists, the fallback is to estimate the profile by reading the application's request-building code.